**Setting up a CI job that manages Claude Tag Bundles. What goes on the access checklist?**

Check these three items:

- **Organization:** It must be a Claude Enterprise organization. The Claude Tag API isn't available to others.
- **Beta status:** The API is in beta, and its beta header is `experimental-claude-tag-2026-10-21`.
- **Key:** Put an Enterprise Admin API key in `ANTHROPIC_API_KEY`. Reading requires the `read:claude_tag` scope, and making changes requires `write:claude_tag`.

A Bundle is a named set of access (connectors, repositories, plugins, and similar) that you attach to Slack channels or workspaces. A job that only reports on Bundles needs the read scope. A job that attaches, detaches, or edits them makes changes, so its key needs the write scope.